**Q: We want nobody at our company using Opus in Claude Code. I disabled it in Vertex, so we're done, right?**

Not necessarily. Even when Opus is disabled in Vertex, users may still be able to switch models inside Claude Code, so disabling the model there may not be enough. Rate limiting is the most effective way to block Opus access across an organization.

The place to set it depends on how your organization reaches Claude. On Bedrock or Vertex, open your Bedrock or Vertex project settings and set the Opus rate limit to 0. Organizations that use Claude Code through the Claude Console configure the restriction through rate limiting in their Console organization instead. Since you are on Vertex, set the Opus rate limit to 0 in your Vertex project settings.